# How to find Claude Code's own classifier requests in usage data

When the server's auto mode checks don't reach a Claude Code session, Claude Code sends its own classifier requests to vet actions such as shell commands. On v2.1.326 and later, these requests are included in `/usage` and OpenTelemetry totals if you authenticate with credentials such as an API key, a cloud account, or an Enterprise `/login` sign-in. Skip the session transcript: the individual requests aren't there.

**In the terminal**

1. Open the `/usage` dialog.
2. Go to the `Usage by model` label.
3. Read the row for the classifier's model, which is Claude Sonnet 5 by default.

That row counts any other use of the same model too, so it isn't a pure classifier figure when the session uses Claude Sonnet 5 for other work.

**In OpenTelemetry cost and token metrics**

1. Filter the `query_source` attribute for `"auxiliary"`.
2. Group the result by the `model` attribute.
3. Look at the group for the classifier's model.

Any other `"auxiliary"` usage of that model lands in the same group.

**In OpenTelemetry `api_request` events**

To see requests one at a time, filter `api_request` events on the `query_source` attribute for `"auto_mode"`. This view needs Claude Code v2.1.349 or later, and its results can include other auto mode checks.

The filter values differ by signal: the metrics use `"auxiliary"`, while the events use `"auto_mode"`.